**How to tell when an EFS matter goes to the account team**

Not every step toward Enterprise Frontier Safeguards (EFS), a beta offering, happens in the Verification Portal, Anthropic's site for applying to programs. Use these cases to decide when to contact people instead.

**Contact the account team to get access on Claude Models on Google Cloud (Google managed).** A company without an account team contacts the Anthropic sales team. The other platforms differ: AWS provides access on Amazon Bedrock, while Claude Platform, Claude Platform on AWS and Claude Models on Google Cloud (Anthropic managed) use a portal application.

**Contact the account team for an internal organization on two platforms.** On Claude Platform on AWS and Claude Models on Google Cloud (Anthropic managed), a company that serves customers from a separate organization applies from that organization. For EFS in the internal organization, it asks the account team and does not open the portal from there.

**Report access programs before applying.** Tell the account team or Anthropic support which Anthropic access programs your organizations use. The Cyber Verification Program works alongside EFS, but some programs don't. The portal can accept an application from an organization unable to use what it requested, so acceptance doesn't settle the question. Check HIPAA readiness at the same time, since an organization with it turned on can't get EFS.

**Keep one confirmation out of the conversation.** A company with both a Business Associate Agreement (BAA) with Anthropic and Legacy zero data retention must not tell its account team, or state in the portal, that its current organization is free of protected health information. That company uses EFS in a new organization.